**Two Claude Science update types: SSH hosts and model endpoints**

`claude_science_ssh_hosts_enabled` and `claude_science_scientific_model_endpoints_enabled` are update types in a Compliance API `ClaudeOrganizationSettingsUpdated` activity from `GET /v1/compliance/activities`. The first records a change to the organization's Claude Science SSH hosts setting. The second records a change to the scientific model endpoints setting of the standalone Claude Science desktop app. In both, `current_value` and `previous_value` are boolean or null.

```json
{
  "type": "claude_science_ssh_hosts_enabled",
  "current_value": true,
  "previous_value": null
}
```